Marta, a technical editor, wanted a cream background in the Claude Desktop app's Code tab. She set it up, started working, and the window looked exactly as before.

Her colors come from a Claude Code mod, a plugin whose code calls `$.theme.set`. When a mod's colors never appear in the Code tab, or later vanish, four causes are worth checking:

- an old version, since colors need Claude Code v2.1.324 or later in the Code tab
- a mod that didn't load
- a theme that the app refused
- another `$.theme` call, from any mod in the session, that wiped the earlier one

One setup is exempt. With a third-party provider in place of a Claude account in Claude Desktop v5.11492.5 or earlier, the Code tab keeps its own colors, and Marta would skip all four checks.